# Diagnosing Zoom WebSockets Event Subscriptions

The Zoom plugin for Claude is a partner-built plugin in Anthropic's knowledge-work-plugins GitHub repository, meant for planning, building and debugging Zoom integrations. Its WebSockets skill includes a troubleshooting guide, `skills/websockets/troubleshooting/common-issues.md`, which offers quick diagnostics for Zoom WebSockets event subscriptions. In such a subscription, an app selects event topics and receives matching events as messages over an open WebSocket connection.

Three problems are covered: locating the WebSocket URL, connections that disconnect or loop while reconnecting, and connections on which no events arrive.

The first problem is a misunderstanding rather than a fault. A developer looks for one `wss://...` endpoint that every app can share and cannot find it. According to the guide, each connection is parameterized by two things: the subscription, identified by its `subscriptionId`, and an access token. The guide refers readers to `connection.md` for more.

For the second problem, the guide names three common causes. The access token may have expired, since tokens typically last about 1 hour. The subscription's single-connection limit may have been triggered. Or the client may lack heartbeat or keep-alive handling, meaning the periodic signals that show a connection is still in use.

Silence on the connection, the third problem, has two common causes in the guide's account. Either the event topics the app subscribed to differ from what the developer is testing, or the app or subscription has not been enabled or deployed in the way the account settings require.